`2026-10-21` is a Claude API version, and the earliest Anthropic Python SDK release that uses it is 2.0.0. Each Claude API request uses an API version, which in the `anthropic` package is the one that was current when the SDK's major version was released. Releases of the SDK before 2.0.0 do not use `2026-10-21`.